**Why a correct login doesn't reach the right seat**

Priya runs IT for a logistics firm on a Claude Enterprise plan. She assigned forty dispatchers to Claude in OneLogin and their seats were created, yet when they sign in with their company login, they can't get in.

Claude uses email as the primary identifier to match a single sign-on (SSO) login to a provisioned seat, and it requires an exact string match. In OneLogin, SCIM provisioning (which creates the seats) and SAML SSO (which handles the login) are configured independently, in separate tabs of the Claude app: **Parameters** for SCIM, and **SSO** (or Parameters with SAML-specific fields) for SAML. Each can pull from a different user profile field. When they do, the emails differ and access is blocked. Priya needs to check both places and align them. This applies to Enterprise plans and Console organizations using SCIM provisioning.